Did a request for 8,192 output tokens from Claude Sonnet 3.5 need a special header after August 19, 2024? It did not. Anthropic took that output length out of beta in the Claude API on that date, so the opt-in step went away. The header that developers could then leave out was the one introduced for the beta on July 15, 2024:

```
anthropic-beta: max-tokens-3-5-sonnet-2024-07-15
```